**Q: How does the contract-review SaaS example end? Any file output?**

The worked SaaS example for the contract-review skill in Anthropic's Small Business plugin closes its review with a disclaimer: "This is not legal advice. For binding decisions, consult an attorney." After that it reports a file export. The file is a redlined DOCX, a Word document in which the suggested contract changes are marked in tracked-changes format. Its name follows the pattern contract-review-redline-[date].docx, and the one shown in the example is `contract-review-redline-2026-05-01.docx`. The suggested changes come from the review's red and yellow flags on the fictional vendor agreement.